`MERCHANT_FENCE`, defined in `merchant_agent/fencing.py`, is the fence that wraps tool output for the reference merchant agent in the GitHub repository anthropics/commerce-agents. Every tool result the agent receives comes back inside it. The agent shares the mechanisms in `commerce_common/` (the repository path `commerce-common/commerce_common/`), but four parts belong to the merchant agent alone: its prompt, its tools, its gates and its executor.